A non-lawyer about to send a DPIA or equivalent assessment to a regulator is asked whether an attorney has reviewed it, and nothing proceeds without an explicit yes. If not, the user gets a 1-page brief for an attorney covering regime and regulator, the reason for submitting, identified and residual risk, flagged uncertainty, and three pre-filing questions, plus a pointer to a professional regulator's referral service, such as the SRA/Bar Standards Board in England & Wales. The role comes from `## Who's using this` in the config CLAUDE.md. These instructions to Claude are in pia-generation, a skill of Anthropic's privacy-legal plugin.